A junior developer is adding a self-view to a React app for guitar lessons, so the teacher can see their own hands on the fretboard. He asks when and how the component should put the teacher's own camera feed on the page.

The React pattern in the Zoom plugin's Video SDK Web reference (partner-built, in anthropics/knowledge-work-plugins) uses a `useEffect` for the local user's video in the Zoom Video SDK for Web. It depends on `[isVideoOn, stream, currentUserId]` and acts only when all three are set:

```typescript
useEffect(() => {
  if (isVideoOn && stream && currentUserId) {
    const attach = async () => {
      const element = await stream.attachVideo(currentUserId, VideoQuality.Video_360P);
      containerRef.current?.appendChild(element);
    };
    attach();
  }
}, [isVideoOn, stream, currentUserId]);
```

`attachVideo()` returns an element, and `containerRef.current?.appendChild(element)` adds it to the container that the ref points to.